To know what signature a Zoom webhook request should carry, a server recomputes it from the request itself. The text to be hashed has the form `v0:<timestamp>:<body>`, where the timestamp is the `x-zm-request-timestamp` header and the body is `JSON.stringify(req.body)`:

```javascript
const message = `v0:${req.headers['x-zm-request-timestamp']}:${JSON.stringify(req.body)}`;
```

Hashing this with HMAC-SHA256, keyed by the webhook secret, gives a hex digest, and adding the prefix `v0=` gives the value to expect. Note the two prefixes: a colon follows `v0` in the message, an equals sign in the signature. This recipe comes from the Zoom plugin's REST API authentication guide in Anthropic's knowledge-work-plugins repository.